**Aliases and pinned snapshots in "Model IDs and versioning"**

Within the Claude Platform documentation, the page titled "Model IDs and versioning" explains how aliases and pinned snapshots of Claude models work, and it treats them alongside model IDs. Its address is https://platform.claude.com/docs/en/about-claude/models/model-ids-and-versions. A model ID is the string that identifies a model on a given platform, and it can differ between platforms. Claude Mythos 5.1, which requires verification through one of Anthropic's verification programs, is `claude-mythos-5-1` on the Claude API and Microsoft Foundry, but `anthropic.claude-mythos-5-1` on Amazon Bedrock.